# Briefing: What `daily-production-report` Reads

**Subject.** `daily-production-report` is the skill in the Claude for Manufacturing plugin that builds a plant's morning production report.

**Locating the plant setup.** The skill tells Claude to begin by running this command from the task's own folder, and never to `cd` into the plugin:

```
python3 -I <this skill's folder>/../../shared/scripts/plant_setup.py find
```

Claude is then to do the `setup_page_first` step, read the plant profile at `profile_path`, and read any rate at `rates_path`.

**Primary input.** A consolidated dataset from the `data-consolidate` skill is required. The report runs on export-only data and writes nothing to any system of record.

**Exports.** The production plan arrives as a planning export, and actual good and scrap output as an export from the MES (manufacturing execution system). Both are CSV or XLSX files in the M365 folder. Downtime events with reason codes come as a CSV from the MES or a historian.

**Records from other skills.** `breakdown-diagnosis` supplies new diagnoses. `morning-plant-pulse` supplies stored day history, but only inside Chain 3, the plugin's overnight run of the report.

**Connectors, when connected.** The ERP (enterprise resource planning system), either Oracle NetSuite or Infor M3, is read for standard cost and open work orders. Infor M3 gives no standard cost per part, so the plant profile's cost read order applies in that case. A CMMS (maintenance management system) connector provides maintenance work orders in progress, with Limble as the worked example; without one, the maintenance export is used.

**Thresholds.** The profile's `OEE thresholds` line is optional. When it is absent, default thresholds for OEE (overall equipment effectiveness) apply and are labelled not confirmed.